**If I use the Admin API to sign someone out of Claude everywhere, does that lock them out for good?**

No. The capability, added to the Admin API in beta on November 5, 2026, signed a member of a Claude Enterprise (claude.ai) organization out of Claude everywhere, but it left membership untouched. The person stayed in the organization and could sign in again, so it was no substitute for removing a member.

Two more points matter before you script it. The request was used with a beta header, and despite the word "everywhere" there were things that it did not end. The "Sign a member out everywhere" documentation gives the header and describes what the request leaves in place.